**The `assistant` and `user` roles in a Claude tool-use loop**

The `assistant` role and the `user` role each hold a specific part of a tool exchange with Claude on Google Cloud's Vertex AI. Claude's response is added to the message history as an `assistant` message. The tool result blocks, which carry the output of the functions that the server ran, are added as a `user` message. Both are in the history before the next request goes out. In Python, the application's own helpers do this inside the loop:

```python
response = chat(messages)
add_assistant_message(messages, response)  # "role": "assistant"

# when the response asks for a tool
tool_result_blocks = run_tools(response)
add_user_message(messages, tool_result_blocks)  # "role": "user"
```